How are leading financial institutions changing their operations with Claude, and how do industry leaders push AI transformation forward at scale? An on-demand webinar on claude.com takes up both questions, with leaders from the financial services industry speaking for themselves about that work. The webinar is titled "Advancing Claude for Financial Services."